The **Active** label in **Storage destinations** can appear while a workspace's change to customer-owned storage (Enterprise Frontier Safeguards, or EFS, in beta) is still pending. An **Active** Amazon S3 bucket with nothing new under `slab/` or `safeguards-data/slab/` is expected at that stage, even after a successful setup. Meanwhile, the workspace's Sealed Safety Data might go to Anthropic-managed storage. Claude Platform has one exception: for an existing Legacy Zero Data Retention (ZDR) workspace getting its first bucket, Anthropic retains no more of the workspace's data than on Legacy ZDR until the change takes effect.